A treasurer at a furniture exporter asks varied questions during a month: what a central bank's rate is, how prices are moving, when employment figures are due. She wonders whether one Claude add-on covers that spread or only exchange rates.

The FXMacroData plugin for Claude has a skill with the lowercase name fxmacrodata, and its description answers her. It tells Claude to use FXMacroData tools for currency pairs, FX (foreign exchange) spot rates, central-bank policy rates, CPI/inflation, GDP, jobs data, bond yields, commodities, COT positioning, FX sessions and economic release calendars. Her three examples each match an item: policy rates, CPI/inflation, and jobs data together with release calendars. She can check future questions against those topics in the same way after adding the plugin from its Claude marketplace page with "Add to Claude".